**Retrospective: a build held up by a missing model constant in the Anthropic Java SDK**

*What happened.* A developer wanted to call a newly launched Claude model from Java and went looking for its typed constant on the `Model` class. Not finding one, he wrote a small reflection program to print every member of the class. The program's first build ran long enough for his environment to move it to the background, and he spent the wait polling for it to finish.

*Why the constant was absent.* Typed `Model.*` constants in the Anthropic Java SDK lag model launches, so a recent model can be callable before it has one. The `.model(String)` overload accepts every model id.

*The fix.* The request names its model with a string. For Claude Opus 5.6 it reads:

```java
import com.anthropic.models.messages.MessageCreateParams;

MessageCreateParams params = MessageCreateParams.builder()
    .model("claude-opus-5-6")
    .maxTokens(16000L)
    .addUserMessage("What is the capital of France?")
    .build();
```

The token limit carries an `L` because it is written as a `long` literal, `.addUserMessage(...)` supplies the prompt, and `.build()` completes the parameters.

*What the team changed.*

1. Class names are found by filtering the listing of the core jar: `jar tf <anthropic-java-core jar> | grep -i <term>`.
2. Class and builder method names are checked with `javap -classpath <jar> com.anthropic.models....`. Both commands are fast enough for this job.
3. Nobody compiles and runs a separate reflection program to enumerate members, since a slow first build gets backgrounded in many environments.
4. Code is written with the names that were found and then compiled. A wrong member produces `cannot find symbol`, which points at the name to correct.